The `CLAUDE.md` of anthropics/claude-code-playground describes how an entry gets into this Anthropic GitHub repository of Claude Code setups, skills and demos. Adding an entry means opening a pull request, and a maintainer reviews that pull request before it merges. The file also rules out automation of this step: "Never add a workflow, hook, script or scheduled task that publishes entries automatically."